**Q: TRES shows HEX in my wallet, but the validation report says it's "Missing" in DeBank. What usually causes that?**

A: The `tres-asset-balance-validation` skill in the TRES Finance plugin for Claude Code gives the grey Missing badge to an asset that is in TRES Finance but not found in DeBank. According to the skill, these are typically spam or airdrop tokens that DeBank filters out, and it names HEX and ASCZBR as examples. So HEX landing in this category fits the pattern the skill describes. "Typically" is the skill's own qualifier, so not every Missing row is necessarily spam. Missing assets are counted on the report's summary cards, and the HTML version has a Missing filter button.